**Q: After twenty years of advising, I don't need a long to-do list for a family. I want to know what matters most. Can Zocks Advisor Intelligence narrow it down?**

That is the job of `next-best-action`, a skill in the Zocks Advisor Intelligence plugin for Claude. It runs a deep analysis of a single household, names the one highest-value next action, and, in the words of the plugin's listing, does so while "proving why." The issues it considers include unused tax space, a closing Roth conversion window, RMD and IRMAA sequencing, and Social Security. It works only with the Zocks MCP connection and refuses to run without it.